**Adapting a cURL template for EFS Admin API requests**

*I have a cURL wrapper from an older project with a version date baked in and no beta header. What has to change for customer-owned storage?*

Set three headers. Admin API requests for customer-owned storage, the Enterprise Frontier Safeguards (EFS, beta) feature that keeps a workspace's Sealed Safety Data in your own bucket, each carry a version header, the EFS beta header, and a bearer token:

```bash
-H "anthropic-version: 2026-10-21" \
-H "anthropic-beta: efs-2026-10-01" \
-H "authorization: Bearer $ANTHROPIC_AUTH_TOKEN"
```

`ANTHROPIC_AUTH_TOKEN` holds an access token with the `org:admin` scope, from an account that has the admin role. Since the token is short-lived, replace it if a request returns a 401 error.